A description of the agent's act and a suggested remedy both come with a risk detection finding in Claude Managed Agents, and an administrator sees them by expanding the finding. For the account of what the flagged agent did, read **What Claude found**. For the fix that is recommended, read **What to do**.